`portfolio-rebalance-review`, a skill in Anthropic's Claude for Financial Advisors plugin, has a rule for requests it calls meeting-shaped, meaning that the advisor wants an agenda, talking points or an account of what's changed since they last met the client. The skill tells Claude to cover what was asked about the portfolio within the review and to offer the `/pre-meeting` skill for the meeting itself. Claude is not to build an agenda or talking points into the portfolio review.